The `cold-start-interview` skill in Anthropic's product-legal plugin (anthropics/claude-for-legal) says its handling of non-lawyer users "isn't a disclaimer." It describes it as the plugin knowing the difference between what it is good at, namely research, organization and structure, and licensed legal judgment about the user's specific situation, which a tool can't give. The skill adds that a few hours of a lawyer's time at the right moment is usually cheaper than the mistake.